`retiredKeys`, `retiredBuckets` and `expiresAt` are the Java SDK and PHP SDK names for three fields in a Google Cloud project's data controls, which belong to the beta data controls API for Enterprise Frontier Safeguards (EFS) on the Claude API.

| Java and PHP | API name | Content |
|---|---|---|
| `retiredKeys` | `retired_keys` | Keys that EFS no longer uses for new data |
| `retiredBuckets` | `retired_buckets` | Buckets that EFS no longer uses for new data |
| `expiresAt` | `expires_at` | Time until which the old key or bucket must be kept |